**Q: I set an allow rule in Claude Code so artifact updates go through without prompts, but I still get asked for some of them. What decides which ones?**

The artifact's audience decides. Claude Code 2.1.323 (November 12, 2026) changed artifact updates to ask first in two situations, even when an allow rule covers them: when people outside your organization can see the artifact, and when Claude can't check who can see it. Your rule isn't broken. If a prompt appears despite it, the artifact is either visible beyond your organization or its visibility couldn't be determined.